**Q: We already run a vector database and a RAG framework. Which third-party tools have Claude examples, and is there one for questions spanning many documents?**

A: The Claude Cookbook's integration recipes for RAG (retrieval-augmented generation) from February and March 2024 connect Claude to four tools. The Pinecone vector database recipe is from February 2024. The MongoDB, LangChain v1 agents and LlamaIndex recipes are from March 2024.

Two LlamaIndex recipes by Ravi Theja address multi-document work. In "RouterQuery engine", `RouterQueryEngine` routes queries to different indices for multi-document search. In "SubQuestionQueryEngine", `SubQuestionQueryEngine` decomposes a complex query into sub-questions across multiple documents. Choose the router when each question needs to reach the right index, and the sub-question engine when one question has to be broken into parts.